**I'd like to pipe window titles and clipboard contents from my Claude-driven desktop into a helper script. Any catch?**

Check them first, because none of that text is trustworthy. When you use the beta computer toolset in the Python or TypeScript SDK, treat everything on the screen as untrusted, window titles and clipboard text included. Don't execute it, and don't forward it to other code unchecked.

The same caution applies to the agent loop itself. Whatever is displayed steers the next action Claude takes, which gives on-screen content a way in: a web page or a notification can try to get Claude typing into the wrong window, or try to set off an action with real effects. The SDK doesn't take care of this precaution, so it falls to your driver and your deployment.